Context size does not separate the current Claude models, since all offer 1M tokens of context and 128K of synchronous Messages API output. Apart from Claude Sonnet 5.6, the options per million input / output tokens are these. Pricing from $0.10 / $0.50, adaptive thinking and a June 2026 knowledge cutoff describe Claude Haiku 5.5. At $4 / $20, with always-on adaptive thinking and an October 2026 cutoff, there is Claude Opus 5.6. The $8 / $40 model with always-on adaptive thinking and a June 2026 cutoff is Claude Fable 5.2.